Two services at a retailer maintain labels on claude.ai projects: one owns cost centers, the other team names. To avoid wiping each other's data, both fetch every label, merge, resend everything, and carry rollback code for half-applied writes.

The beta Admin API for Claude Enterprise project tags makes that unnecessary. An update request changes only the tags it names, so the finance service can send its own tag key (the category) and value alone. In the Python SDK:

```python
client = anthropic.Anthropic()

client.beta.organization.apps.projects.tags.update(
    "claude_proj_01KGp4eZNug9ri4kE35RSppq",
    tags={"cost_code": "CC-2075"},
)
```

The project's `team` tag stays as it was. A request is also all-or-nothing: when it names several tags and the API refuses any one of them, nothing changes, so there is no partial result from that request to undo.